# Troubleshooting: kept thinking fails after compaction

**Applies to:** Claude API compaction (beta header `compact-2026-09-04`) on models with preserved thinking, such as claude-opus-5-5, when thinking blocks are sent back in kept turns, meaning the turns that follow the compaction block.

**Symptom:** Compaction returned a block, but thinking in the kept turns failed on a later request.

**Explanation:** These models run a prefix check, which tests a thinking block against the conversation that produced it. Breaking a condition doesn't make the compaction block unusable, and the API goes on accepting it. The failure lands on the kept thinking, at the first later request that sends it.

**Causes to check:**

- *A changed system prompt or tool list.* Compare `system` and `tools` across the requests that produced the thinking, the compaction request and everything after it. They must match, apart from a tool marked `defer_loading: true` that nothing has referenced.
- *An altered kept message.* Each one has to match your history exactly.
- *A gap or insertion at the boundary.* No message may be skipped or added between the last summarized message and the first kept one.
- *Resent history.* Messages that the summary covers must not appear again.
- *A misplaced system message.* A `role: "system"` entry inserted ahead of the kept turns, or between two of them, invalidates every kept thinking block after it. It belongs directly after the new `user` message.

**Variant: the compaction request itself fails.** That request runs the prefix check on whatever thinking blocks it carries. An edited message, or a different `system` or `tools`, can fail it before any block is returned. The `thinking.block_binding.prefix_mismatch_behavior` setting, which needs the `thinking-binding-controls-2026-08-01` beta header, governs what happens on a mismatch.